Server authors who serve Agent Skills over the Model Context Protocol (MCP) benefit from an easy way to declare a skill, and client authors benefit from an obvious starting point for fetching one. SDK helpers can supply both by rephrasing resource operations in skill terms, each helper mapping to a single protocol call and a fixed URI pattern. These helpers are the convenience wrappers that SEP-2640, the MCP Skills Extension (created 2026-04-23, Final), asks SDK maintainers to provide. The request belongs to its implementation guidelines, which are recommendations outside the normative specification.